Nothing special is required to run tools from an MCP (Model Context Protocol) server after the Go SDK's `mcp` package has converted them. They are ordinary `anthropic.BetaTool` values by then, so the beta tool runner, which drives the Claude API tool loop automatically, accepts them like any other slice of that type. The slice and the request parameters go to `client.Beta.Messages.NewToolRunner`, here with `MaxIterations` set to 5.

```go
runner := client.Beta.Messages.NewToolRunner(
    tools, // []anthropic.BetaTool built with mcp.NewBetaTool
    anthropic.BetaToolRunnerParams{BetaMessageNewParams: params, MaxIterations: 5},
)
```